**Better prompt cache hit rates from a stable MCP tool order**

Higher LLM prompt cache hit rates and client-side caching were the two goals behind a recommendation made to Model Context Protocol (MCP) servers in the specification revision dated 2026-07-28. The recommendation, written at SHOULD strength, asked servers to list their tools in a deterministic order. The method it applies to is `tools/list`.